Back from a long lunch, an embedded-systems developer wants to know whether his Claude Code session's cached conversation has expired. His colleague, running the same check, sees a different ending on the line altogether.

In Claude Code v2.1.251 or later, the end of the `Prompt cache (main)` line in `/usage` says warm or cold. Warm means the cached prefix is still within its cache lifetime, shown with the TTL (time to live) in effect:

```text
warm (1h TTL, last activity 40s ago)
```

Cold means the prefix is past that lifetime, and the line then shows how long the session has been idle.

The colleague's line ends with `no prompt caching reported by the API`. Claude Code prints that instead of warm or cold when no response has reported cache tokens. The status describes the main conversation only, not subagents.